**Design note: operating a non-promptable product recommender on Claude**

Our recommender calls the Claude API, and we classify it as non-promptable, which depends on limits that our product enforces. Guardrails for this classification fall into three groups: those that limit output, those that limit instructions, and those that keep limits working. This note records our output limit and two upkeep practices from the third group.

**Output limit.** We use structured outputs, the feature that holds Claude's response to a schema. Claude returns product IDs, our code looks each one up, and the customer sees our catalog data with no free text from Claude.

**Dependency to check.** Using a customer-managed key turns off or changes certain features, and structured outputs with some models are on that list. Our output limit rests on this feature. Before adopting such a key, or before switching models while using one, we will check how structured outputs are affected for the model in question.

**Testing.** We try to break the limit ahead of launch. We run the attempt again on each of three triggers:

- the model changes
- the prompt changes
- a feature changes

Each round's results are written down and kept. For example, a new "compare products" feature counts as a feature change, so it calls for a fresh round.

**Monitoring.** In production we watch for replies that exceed the limit. When someone keeps trying to get around it, we throttle or block that person.